A `read:org_audit` or `read:compliance_org_data` key created for all linked organizations gives cross-organization read access in the Claude Enterprise Plugins API. Linked organizations are the several Claude organizations a company keeps under one parent organization. To read one of them, the key adds that organization's ID as the `organization_id` query parameter on any `GET` endpoint. Two limits apply: the target organization needs access to the Plugins API itself, and the parameter is not accepted on writes.